AI Fluency for Builders, a Claude Academy course for product people, engineers and makers, contains 9 lessons and takes about 3 hours to work through. It includes 1 quiz, which comes at the end of the course. Learners who complete that final quiz earn the course's completion badge.